How does a record appear at all when someone at Anthropic opens a prompt? The question comes up while a developer at a sheet-music marketplace reviews the audit feed for its listing-description writer, built on the Claude Messages API. He has been picturing reviewers filling in a logbook at the end of the day.

Access Transparency, the feature that records human access by Anthropic personnel for eligible customers, relies on instrumentation. Anthropic's internal tooling that can reach an organization's covered content is built to emit an event on each view. Covered content means eligible prompts and responses from the Messages API or Claude Code sessions.

The emitted event reaches the marketplace as an `anthropic_access` activity in its Compliance API Activity Feed. It stands for a human view, since Anthropic's automated safety systems generate no such events.